At a planning meeting, the product head wants faster shipping, the security head wants fewer surprises, and the chief technology officer notices that each is measuring something different. Step 1 of Anthropic's "The path to an AI-native SDLC" (December 17, 2026) addresses this. Engineering, security, product and release must align on the same targets and desired outcomes, or teams can start working at cross purposes.

The method is to pick two numbers. One measures speed, and it identifies the bottleneck. The other measures quality, and it ensures that added speed doesn't come from reducing the integrity of the final output. Stage-specific goals are allowed as well, but the authors say overall targets help focus effort and scope. The CTO's job in that meeting is to get all four groups to agree on one speed number and one quality number.